**Agent teams need an interactive Claude Code session**

Agent teams, an experimental Claude Code feature, can spawn teammates only in an interactive session. In non-interactive mode with the `-p` flag, which includes Agent SDK sessions, Claude doesn't spawn teammates. A subagent that Claude names runs there as an ordinary subagent, even when agent teams are enabled through `CLAUDE_CODE_EXPERIMENTAL_AGENT_TEAMS=1`.